**Keeping local customizations out of pipelines, tests, and production agents**

Multi-tenant systems, test environments, deployed applications, and CI/CD pipelines are places where local customizations should not leak into an agent. The Claude Agent SDK loads user, project, and local filesystem settings by default, so isolation is particularly important there. It is requested with an empty list: `setting_sources=[]` for Python or `settingSources: []` for TypeScript. Python projects on SDK 0.1.59 or earlier must upgrade first, as those versions treated the empty list the same as omitting the option. In either language, a few inputs are outside this option's control and still get read.